**My validation code assumes every External Storage ID begins with `estrg_`, but I'm seeing one that looks like an ARN. Bug?**

That's expected in one case. In the Claude API's External Storage beta (`anthropic-beta: efs-2026-10-01`), an object's `id` normally starts with `estrg_`, as in `estrg_01SDCCSbTxrXDpWc1phhtcfK`.

The exception applies when two conditions hold together: you are working through Claude Platform on AWS, and the storage's `provider_config.type` is `aws`, meaning an Amazon S3 bucket. Such storage uses its bucket ARN as its ID, in this form:

```
arn:<partition>:s3:::<bucket_name>
```

Here `<partition>` is the partition of the bucket's region and `<bucket_name>` is the bucket's name. If your code runs through Claude Platform on AWS, let it accept both ID formats.